**Keeping a turn alive while hooks take a long time**

When hooks run for a long stretch in a `claude -p` or SDK session, the host, Claude Desktop for example, could end the turn as hung. Claude Code 2.1.323 addressed this, provided the host includes that version. At an interval of 30 seconds, for as long as the hooks keep running, Claude Code emits what its changelog calls a progress heartbeat.